**HTTP `401` as the trigger for MCP sign-in in Claude Desktop**

HTTP `401` is the response that Claude Desktop needs from a managed MCP server before it starts OAuth sign-in. Whoever runs the server, or a gateway placed in front of it, must make sure that requests without authentication get this status. Answering such a request with a redirect to a sign-in page isn't a substitute, because Claude Desktop doesn't begin sign-in in response to a redirect.